# The Five `matter-workspace` Subcommands Compared

In the product-legal plugin of Anthropic's `anthropics/claude-for-legal` repository, `/product-legal:matter-workspace` manages per-client workspaces called matters, each named by a slug. Its argument hint is `<new | list | switch | close | none> [slug]`.

| Subcommand | Purpose | What it touches |
|---|---|---|
| `new <slug>` | Create a matter after a short intake | Writes the matter's files |
| `list` | Show matters with status and active flag | Enumerates `matters/*/matter.md` |
| `switch <slug>` | Set the active matter | Edits the `Active matter:` line |
| `close <slug>` | Archive a matter | Moves the folder and logs the date in `history.md` |
| `none` | Detach and work at practice level only | Edits the `Active matter:` line |

`switch` and `none` work on the same place: the `Active matter:` line under `## Matter workspaces` in the practice-level CLAUDE.md. That line alone determines which matter is active, and the plugin keeps no separate state file. After `none`, its value is `none — practice-level context only`.

`close` differs from `none` because it relocates a folder, from `matters/<slug>/` to `matters/_archived/<slug>/`. Archiving is not deletion. A closed matter is no longer active but stays readable for retention and conflicts purposes.

All five share a precondition. The skill directs Claude to begin by reading `~/.claude/plugins/config/claude-for-legal/product-legal/CLAUDE.md` and checking `## Matter workspaces`. If `Enabled` is `✗`, the skill does not run. Since in-house users are expected to be in that state, Claude gives an explanation rather than an error, and suggests that anyone working across multiple clients re-run `/product-legal:cold-start-interview --redo` and select a private-practice setting.